To get a first draft from Claude that is closer to what's needed, tell it who will read the work and what they will do with it, and show it a model to follow. A line such as "This is for my leadership team, who will use it to set next quarter's budget" covers audience and purpose. An attached screenshot, doc or deck works best with a note on which aspect to borrow, like "Match the structure of this deck, not its colors." Both habits improve the first version of a Claude artifact.